If the app isn't available right after you accept an invitation, a delay of a few minutes is possible. Also check that your phone's Apple or Google account is the one linked to your waitlist email, because that address controls access. The sequence runs from opening the invitation on the phone, through the iPhone or Android instructions, to signing in with your Claude account. Completing it gets you into Claude Duet, the research preview of Claude for Pro, Max, and Ultra plans in Brazil, India, Indonesia, Japan, and the US.